A developer at a ticketing startup has a sales export on disk and keeps reading it into a string to glue onto his prompts. He would rather hand the file over once and point to it afterwards.

The Files API on the Claude API does this. In the Anthropic Python SDK, the Claude Cookbook guide "Cost Optimization on the Claude API" (August 9, 2026) uploaded through the beta namespace, passing a tuple of file name, bytes and media type:

```python
from pathlib import Path
import anthropic

client = anthropic.Anthropic()
path = Path("ticket_sales.csv")
uploaded = client.beta.files.upload(
    file=(path.name, path.read_bytes(), "text/csv"),
)
```

The returned `uploaded.id` is the file ID for later requests. For example, a content block `{"type": "container_upload", "file_id": uploaded.id}` mounts the file into the code execution tool's sandbox, in a request that carries the header `anthropic-beta: files-api-2025-04-14`.